After several acquisitions, a pest-control group runs services in C#, Java, PHP, Ruby and Rust. Each team wants to read the tool list from a token-protected internal Model Context Protocol (MCP) server and declare those tools as custom tools on a Claude Managed Agents (beta) agent.

Every language has an MCP SDK to install alongside the Anthropic SDK, and one transport option that carries credentials:

- C#: `dotnet add package ModelContextProtocol`, with `AdditionalHeaders`.
- Java: `com.anthropic:anthropic-java-mcp`, with `.customizeRequest()`.
- PHP: `composer require mcp/sdk`, with `headers`.
- Ruby: `bundle add mcp faraday event_stream_parser`, with `headers`.
- Rust: `cargo add rmcp --features client,transport-streamable-http-client-reqwest`, with `.custom_headers()`.

One limit applies to all five. `EnvironmentWorker`, the prebuilt class that serves the wrapped tools from a self-hosted sandbox, exists only in the Python, TypeScript and Go SDKs.